A tool call that returns `tool_reference` blocks gets exactly one result in the Claude Messages API. Rather than opening with a running result, wait for the tool to finish and send a final result made up of those blocks alone. Adding anything else to it causes the `cannot be mixed with other content` error. Placing even a lone `tool_reference` block in an async running or late result causes a different 400 error, ``a `tool_result` that holds a `tool_reference` block``.